"The older small model must be the cheaper one," reasons a developer at an online stamp-auction site, leaving the nightly lot-categorizing job on Claude Haiku 4.5.

Prices in the Message Batches API, the asynchronous route billed at 50 percent of standard API prices, say otherwise. Claude Haiku 4.5 costs $0.50 / MTok for batch input and $2.50 / MTok for batch output, where MTok is one million tokens. Claude Haiku 5.5 has two tiers, and both are lower:

- Prompts up to 100,000 tokens: $0.05 / MTok input, $0.25 / MTok output
- Prompts over 100,000 tokens: $0.25 / MTok input, $1.25 / MTok output

Lot descriptions are short, so the relevant comparison is the first tier, where Claude Haiku 4.5 costs ten times as much per token. Against the long-prompt tier, Claude Haiku 4.5 still costs double.